**Writing an integration test around `client.beta.deployments.create` in TypeScript for Claude Managed Agents. What's in the response that's worth asserting on?**

Three fields are useful. A deployment in the Managed Agents beta fires sessions on a cron schedule, and the create response includes `status` for the deployment's state, `paused_reason`, and `schedule.upcoming_runs_at`, which holds the next fire times. That last field is nested under `schedule`, so don't look for it at the top level. If your request sent the schedule below, the test can compare `schedule.upcoming_runs_at` with the times that you expect from this expression and timezone:

```json
"schedule": {
  "type": "cron",
  "expression": "0 20 * * 5",
  "timezone": "America/New_York"
}
```